**What you sent isn't what came back**

A returned credential that omits your tenant, or shows `null` where your scope should be, shouldn't be kept. Delete it, then add it afresh, either with `ant beta:vaults:credentials create` passing the object in `--auth`, or with this request:

```bash
curl -sS --fail-with-body "$ANTHROPIC_BASE_URL/v1/vaults/vlt_011CZkZDLs7fYzm3hXhGLUvx/credentials" \
  -H "x-api-key: $ANTHROPIC_API_KEY" \
  -H "anthropic-version: 2026-10-21" \
  -H "anthropic-beta: managed-agents-2026-04-01,self-hosted-2026-12-01" \
  -H "content-type: application/json" \
  -d '{"display_name": "Tickets", "auth": {"type": "wag", "mcp_server_url": "https://mcp.example.com/tickets", "scope": "tickets:read"}}'
```

The rule covers `wag` credentials, which provide workload authorization grants (beta) in self-hosted Claude Managed Agents.